**Checking whether your account has unified Claude**

*I'm new to Claude and keep hearing about a "unified" version. I can see both Chat and Cowork when I open the app, so I guess I already have it?*

It's the other way around. Seeing both **Chat** and **Cowork** options in the message box means that the unified Claude experience hasn't been enabled for your account yet. The unified experience combines chat and Claude Cowork in one conversation, so you aren't asked to choose between the two. To check at any time, open Claude and look at the message box. While the two options are still there, keep using chat and Cowork separately. On a Team or Enterprise plan, an Owner can tell you whether **Chat and Cowork unified** is on for you.